Halfway through replacing the key on its Amazon S3 bucket, a wedding-planning assistant's two-person backend team pauses at the bucket's encryption settings. They have a new KMS key ready and want to know how to refer to it and whether any key will do.

For customer-owned storage with Enterprise Frontier Safeguards (beta), the bucket's default encryption is set to the new key named by its key ARN. The key also has to satisfy the requirements for the bucket's key that apply to setups built with your own tooling, so it should be compared against those before the switch.

This applies to teams that created their IAM roles themselves. By this point the External Storage should be deleted, every role except `media-erasure` should have use of the key, and its policy should let Amazon S3 call `kms:GenerateDataKey`. Registering the bucket again and activating it finishes the job.